An IT administrator at a logistics firm, Rahul, is writing a script that hands developers an API key on demand so that nobody pastes keys by hand. His draft prints `Fetching key...`, then the key, then `Done`.

Claude Code's `apiKeyHelper` setting fits this job: Claude Code runs the configured command and uses its output as the credential. The command has to meet these requirements:

- It prints only the key to stdout.
- The key is a single token of printable ASCII.
- The key is up to 16,384 characters long.
- The command exits with code 0.

Rahul's two progress lines violate the first rule and must come off stdout. If he left them in, developers would see `Your apiKeyHelper script is failing`. Running the command directly in a shell shows exactly what it prints.